SEP-1686, the Model Context Protocol (MCP) tasks proposal created 2025-10-20, argued that servers and clients need a way to communicate expectations about how a request will execute. Without that information, a host application cannot make an informed UX decision: whether to block, show a spinner, or let the user continue working. The proposal added that an annotation alone could signal that a request might take extended time, but would provide no mechanism to actively check status or retrieve results later.